# Incident review: a nightly sync replaced a support lead's edit

**System.** A scheduled job uses the Claude Tag API (beta, Claude Enterprise organizations only) to push instructions to Slack channels. Claude Tag is Claude answering in a Slack thread when someone mentions it in a channel.

**What happened.** At 15:10 a support lead edited her channel's instructions by hand. At 02:00 the job sent the instructions stored in our repository. The next morning her wording was gone.

**Cause.** The platform behaved as designed. The API, claude.ai and Slack all write to the same Claude Tag settings, and conflicts are settled by time. The job's write came after the manual edit, so it replaced it. The rule is symmetric: had she edited at 09:00, her text would have displaced the job's value. A value gets no extra priority for having been set through the API.

**How to investigate a case like this.**

- Audit the channel through the API. An audit shows which settings apply and which level each comes from. Every setting has its own values, limits and inheritance rule, so check the rule for the setting in question. A channel's instructions, for example, add to its workspace's.
- Look in the Activity Feed, where Claude Tag events are recorded when a change is made.

**Actions.**

1. Make the repository the place where instruction changes are proposed.
2. Use Claude Tag read-only mode so that people don't edit values the job manages.
3. Keep auditing afterward. Read-only mode stops most manual changes, not all of them, so a stored value can still differ from the repository.